**The bucket is already in my own AWS account**

You don't need a new name when an earlier Terraform apply left the Enterprise Frontier Safeguards (EFS, beta) bucket in your own AWS account. Stay with the name, and pick one of two options: bring back the Terraform folder's state, or use `terraform import`. This is separate from a first apply that breaks off midway through customer-owned storage setup, where repeating the identical apply is enough to create the remaining resources.